A credential's `path_prefixes` in a Claude Tag Bundle are found by reading the credential. A change to `path_prefixes` alone records only `ccr_agent_proxy_rule_updated` in the Activity Feed, and comparing that event with the previous one of the same `rule_id` doesn't show an edit to the prefix text. Read-only credentials are the exception to reading the credential, because their paths appear only in claude.ai. The Claude Tag API is in beta and restricted to Claude Enterprise organizations.